**Does `async` make my event loop handle calls concurrently?**

*My Claude Managed Agents loop in Rust is fully async, so I believed several custom tool calls would be in progress together. They seem to queue up instead.*

Being async doesn't change the order of work inside one loop:

```rust
while let Some(event) = stream.try_next().await? {
    match event {
        // custom tools and approvals run inline here
        _ => {}
    }
}
```

A custom tool (one that your own code executes) or an approval that runs inside a `match` arm has to finish before `try_next()` is called again. The loop therefore answers one call at a time. Move slow tools and approvals into `tokio::spawn` so that the loop keeps reading the session's events, and use `spawn_blocking` when the code is blocking. Managed Agents is a beta feature, reached through `client.beta()`.